**Q: My Claude API request uses `speed: "fast"` with server-side fallback. If the first model refuses, do I pay fast mode rates on the fallback model too?**

It depends on the fallback model. Server-side fallback means the API itself retries a refused request on another model. That fallback attempt runs at fast speed, and is billed at fast speed, when two things are true: the request sets `speed: "fast"`, and you have fast mode on the model taking over. If either is missing, the attempt runs at standard speed. It also drops to standard speed when the fallback model's fast mode rate limit has been reached.

All of this is only the default. Each fallback entry can carry its own `speed` value, which overrides the behavior for that attempt.